**Questions and Answers: Branding Pages in the Small-Business Plugin**

*How does a business's brand reach the pages that Anthropic's small-business plugin builds?*
The plugin's artifact style guide defines every color and font as a CSS custom property, called a token. Once the `## Business context` block carries Brand colors, and optionally a Logo, every HTML artifact from any skill uses them automatically. The `smb-onboard` skill gathers the brand once, from a pasted website link or a description in plain words, and never through a hex code, color picker or upload.

*What changes, and what stays fixed?*
Only token values change; component patterns never do. The semantic tokens `--good`, `--warn` and `--critical` stand apart from the accent and are not repurposed for branding.

*What does an unbranded page use?*
It uses the house default as it is. That includes `--ink` #17211F for primary text, `--paper` #F4F3EE for the background, `--paper-raised` #FFFFFF for cards, `--line` #DEDCD1 for hairline borders, `--accent` #0B6B5C in ledger-teal and `--amber` #B9781F as the "review this" signal.

*Which typefaces are the default?*
Zilla Slab fills `--font-display`, Public Sans fills `--font-body` and IBM Plex Mono fills `--font-mono`. All load from Google Fonts, which the guide describes as the one host the Artifact sandbox allows.

*What if the brand font is not on Google Fonts?*
The skill keeps the house default instead of fighting the CSP, the content security policy. The guide reasons that a close, working substitute beats a font that silently fails to load.

*Can a brand turn a page into marketing material?*
No. The pages are back-office tools such as call sheets, cash snapshots and reorder lists, and the guide's phrase is "A ledger, not a landing page." Hero banners, marketing gradients and giant mission statements are ruled out.